Twenty seconds after clicking **Add**, an Owner at an event-catering company still has no result for her AWS KMS key in Claude Enterprise. She also wonders whether last year's menu-planning work will come under the key.

The wait is normal: on Claude Enterprise, the check that follows adding a customer-managed encryption key (CMEK) can take up to 30 seconds. Success shows **Encryption key configured.**, and she then clicks **Done**. Failure shows **The encryption key couldn't be added.**, in which case she finds the cause and retries. As for the older work, the key protects only data written from then on. Since the key turns off or changes some features for every user, she should also tell staff which features changed.